**After upgrading, our Claude apps gateway prints new warnings at start-up about some of our policies. What are they flagging?**

Claude Code 2.1.319 added two kinds. The first is a set of start-up warnings for policies that have no `desktopHome` and rely on `coworkTabEnabled: false` or on `chatSessionRetentionDays`. These were added ahead of Claude Desktop's November 10 change, so a policy matching that description is worth reviewing.

The second is a boot warning about custom model ids. It covers a case where one policy lists a custom model id by name and another policy's `availableModels` also allows that id. Check which of the two patterns the warning describes, then look at the policies involved.